Halfway through setting up a model for a brewery's tasting-notes generator, a contractor meets an unexpected screen of legal terms with a question about industry, and wonders whether he took a wrong turn.

He is in the right place. The first Claude deployment in Microsoft Foundry includes this step, and in the new Foundry portal it sits between opening the deployment from the model card and configuring it. Three actions are required: review the Azure Marketplace terms, select an industry, and select **Agree and Proceed**. That button accepts the terms and subscribes to the Azure Marketplace offer.

The Marketplace is involved because Claude usage in Microsoft Foundry is paid for through it, billed in Claude Consumption Units. After agreeing, he configures the deployment name, model version and region scope, then selects **Deploy**.